**`claude_desktop_config.json`**

`claude_desktop_config.json` is the configuration file through which Claude for Desktop is set up for Model Context Protocol (MCP) servers. A user opens it in a text editor, such as VS Code, and describes whichever servers the app should use. The file may not exist yet, and in that case the user has to create it. On macOS, VS Code opens it with:

```bash
code ~/Library/Application\ Support/Claude/claude_desktop_config.json
```